To keep testing free, a developer of a language-tutoring app built on Claude grades its feedback on student essays by searching for words like "great". The goal is feedback that encourages learners, yet curt replies containing the keyword pass and warm replies without it fail.

The rule for choosing a grading method in a Claude app eval has two halves. Pick the cheapest method that genuinely measures what matters, and do not let cost push you toward a programmatic check for a property that needs judgment.

An encouraging tone needs judgment, so the substring search measures phrasing and should give way to a judge. One option is pairwise blind comparison, where a judge reads the input and two candidate outputs and picks the better. If the app also returns JSON, validating it against a schema remains deterministic, free and appropriate.